**Design note: handling opaque denials in a Workload Identity Federation client**

A service that uses Workload Identity Federation (WIF) obtains its Anthropic token by sending a JWT, called the assertion, to `POST /v1/oauth/token`. Its error handling should not try to infer a cause from the text of a `401 authentication_error`. Every assertion denial carries the fixed message `Authentication failed`, because distinguishable responses would let callers probe rule configuration. Enumeration is blocked in a similar way: one error covers a `federation_rule_id` that does not exist, one that is archived, and one for which the JWT is not authorized.

**What to catch.** The endpoint uses the standard Claude API error shape, and the Anthropic SDK surfaces failures as `WorkloadIdentityError`. Ruby names it `Anthropic::Credentials::WorkloadIdentityError`, Go returns an `error`, Java uses `UnexpectedStatusCodeException`, C# uses `WorkloadIdentityException`, and PHP uses `OAuthException`.

**What to log.** The HTTP status and the body's error details are available in every language. The request ID is supplied except in C# and PHP, and it sits on the error, in the exception's response headers, or in the message.

**What the runbook should say.** Operators start at the authentication history in the Claude Console. A 401 without a matching entry usually signals an unrecognized rule ID, so they confirm the ID and that the rule is not archived.

Key rotation deserves its own step. A stale JSON Web Key Set (JWKS), a failed JWKS fetch, or a signature from a key outside the set produces the same 401. Issuers in `inline` mode need the rotated keys uploaded. Issuers in `discovery` or `explicit_url` mode need a JWKS endpoint reachable on port 443.